The only product manager at a small logistics startup switches jobs all week. On Monday he writes a spec, on Tuesday he boils down customer call notes, on Wednesday he compares rival products, and on Friday he defends the roadmap. He has been keeping a text file of home-made prompts for each chore.

The Product Management plugin for Claude Cowork covers this range. It provides skills to write specs, synthesize research, run competitive analysis, and keep the roadmap honest. For the spec work, it ships with `/write-spec`, which interviews the product manager on a problem statement and drafts a structured PRD (product requirements document), along with other spec-writing skills. He adds the plugin in Cowork to get these skills as a starting point. Where an admin manages plugins, it may not be available yet; a plain prompt still works for drafting a PRD.